**Building a dashboard on top of `axt-verify`. I planned two buckets, pass and fail. Enough?**

Plan for four. When `axt-verify` checks the Access Transparency transparency log (in beta), every event gets one of these outcomes:

- **Verified:** a leaf (log entry) rebuilt from the served event is committed at the event's index in the signed log.
- **Pending:** the index is beyond the latest published checkpoint.
- **Not logged:** the event was served without an index.
- **Failed:** verification failed, which corresponds to exit status `1`.

The report gives a count per outcome, along with your origin, the tree size and root hash of the verified checkpoint, and the tree size that the append-only check started from. Pass `--json` to receive the same report as one JSON object on each line.